`python3.12`, `use-node-24` and `use-ruby-*` represent the ways to reach a non-default language version in a Claude Managed Agents (beta) cloud sandbox, Anthropic's managed Linux container for `cloud` environments. The first is an ordinary command, because each additional Python version has its own. The others are scripts that get sourced and switch the current shell. For Ruby, the agent sources the `use-ruby-*` script matching the wanted version, found on `PATH`.

```bash
python3.12          # run Python 3.12 by its own command
source use-node-24  # switch this shell to Node.js 24
```